Claude Science in Claude offers more than animations for visualizing data. A user can also ask Claude for an interactive chart, a network, a 3D view, or a map, then open the result in an interactive viewer beside the chat on a computer once Claude Science has been added. Each of these files includes the data it displays, so the user should check it before sharing either the chat or a single result.